**Rerunning MCP tunnel setup on Helm after deleting the CA (Claude Enterprise)**

*I've removed the setup-created CA from the cluster. How do I trigger setup now? I was thinking of bumping the chart version in the same go.*

Leave the version alone. Setup runs through a `helm upgrade` at the chart version and digest you recorded, with no further edit:

```bash
helm upgrade mcp-tunnel \
  oci://us-docker.pkg.dev/anthropic-public-registry/charts/tunnel:<chart-version>@<chart-digest> \
  -n mcp-tunnel \
  -f values.yaml &&
  kubectl -n mcp-tunnel rollout status deployment/mcp-tunnel &&
  kubectl -n mcp-tunnel get pods -l app.kubernetes.io/component=gateway
```

Fill in both placeholders from your records, and swap `mcp-tunnel` for your install's name if it has another. Argo CD users start a manual sync in place of this command. Should setup fail, fix the error and rerun it before moving on.